Sending a new turn to a session that is running in the background became possible in Claude Code 2.1.285. Attempts to resume such a session had been refused; with that release, both the `/resume` slash command and the `--resume` flag open it. Text placed after the session ID becomes the background session's next turn, as in `claude --resume <id> "prompt"`.